Fatima owns a Claude for Government organization and wants her deputy to help manage it. The deputy's directory group is mapped to the User role, and on the **Users** page Fatima finds that she can't pick the higher role for him.

This is intended. Since release 2026.11.13.1 of Claude for Government, Owners can't choose **Owner** on the **Users** page where group mappings, which assign roles from group membership, would undo it.

The same release added the right route: a Primary Owner or a tenant administrator can make a member an Owner even when group mappings make them a User. Fatima should ask one of them to promote her deputy. The Compliance API's `user.role_changed` activity for that change then carries `owner_pinned: true`.